**Five of us share one repo and each has a different Claude API key. How do we write the Python client setup once without anybody's key landing in git?**

Leave the key out of the code altogether. In the Anthropic Python SDK, the `api_key` argument of `Anthropic(...)` defaults to `os.environ.get("ANTHROPIC_API_KEY")`, so it can be omitted:

```python
from anthropic import Anthropic

client = Anthropic()
```

Each developer then supplies the `ANTHROPIC_API_KEY` environment variable locally. The suggested approach is the python-dotenv package with a `.env` file holding a line like this:

```bash
ANTHROPIC_API_KEY="my-anthropic-api-key"
```

The point of that file is to keep the key from being stored in source control, so don't commit it.